The **Storage destinations** list and the retention period together decide when an old Amazon S3 bucket can go in Enterprise Frontier Safeguards (EFS, in beta). The rule is the same whether you move to a new bucket or stop using customer-owned storage. Keep the old bucket, and Anthropic's access to it, until everything inside is past the retention period and the bucket is no longer listed under **Storage destinations** on the Data retention page of the Claude Console. Some objects stay in the bucket even after both conditions are met.